**Briefing: Omnisend MCP in the Claude marketplace**

Omnisend MCP is a listing in the Claude marketplace, found at claude.com/marketplace/plugins/omnisend-mcp. Its one-line description reads "Build, analyze, and improve your Omnisend marketing," and the page carries an "Add to Claude" link. The three verbs in that description set the scope: the integration is meant for making marketing material in Omnisend, for examining Omnisend data, and for working out what to change, all from Claude.

*What a user can do.* The listing names three kinds of hands-on work that happen directly from Claude. A user can create campaigns and automations, build segments, and explore their own Omnisend data. Campaigns, automations and segments are therefore the three things that the listing says a user can make, while data is the thing that a user explores.

*Tools.* Omnisend MCP provides seven tools. Every name starts with the prefix `omnisend_`, and the listing gives them in alphabetical order:

```
omnisend_create
omnisend_delete
omnisend_query
omnisend_reference
omnisend_search
omnisend_tool_schema
omnisend_update
```

The names are built on actions rather than on marketing objects. None of the seven contains the word campaign, automation or segment. Three names refer to changing something (`omnisend_create`, `omnisend_update` and `omnisend_delete`), two refer to looking something up (`omnisend_query` and `omnisend_search`), and the remaining two are `omnisend_reference` and `omnisend_tool_schema`.